**Briefing: PagerDuty endpoints for reporting and stakeholder views**

This briefing summarizes the reporting side of the PagerDuty REST API as documented by the `pagerduty-api` skill in Anthropic's claude-tag-plugins repository.

**Availability.** The analytics endpoints exist on some PagerDuty plan tiers only, so an account may not have them.

**Aggregate numbers.** `POST /analytics/metrics/incidents/all` returns aggregate incident metrics: MTTA, MTTR and counts. Its body has three parts. `filters` takes `created_at_start`, `created_at_end` and `service_ids`; `aggregate_unit` is `day`, `week` or `month`; and `time_zone` completes the request. For a per-service breakdown, `POST /analytics/metrics/incidents/services` accepts the same body shape, and `POST /analytics/metrics/incidents/escalation_policies` breaks the figures down per escalation policy. Workload figures for responders come from `POST /analytics/metrics/responders/all`.

**Row-level data.** When totals are too coarse, `POST /analytics/raw/incidents` returns one row per incident with derived metrics. It uses cursor pagination: the `last` value in a response goes into the next request body as `starting_after`.

**Stakeholder views.** Business services are business-level services, groupings meant for stakeholders. They are listed and created at `GET/POST /business_services` and handled one at a time at `GET/PUT/DELETE /business_services/{id}`. Their current impact state comes from `GET /business_services/impacts`, and `GET /status_dashboards` lists the status dashboards that have been configured.

**Labels.** An account's priority levels, P1–P5, are returned by `GET /priorities`, and the `id` in that response is the value used in an incident's priority reference. Tags are account-wide and live at `GET/POST /tags`. To see which tags a particular user, team or escalation policy carries, call `GET /{entity_type}/{id}/tags`.